Computer use approvals in Claude Code were given new expiry rules in version 2.1.335. An approval ends after 2 hours without computer use. For the clipboard and system shortcuts, that period is 30 minutes. In addition to these idle limits, an approval always ends 24 hours after the user gave it.